**Billing changes in the Compliance API feed**

The Claude API's `GET /v1/compliance/activities` shows that a billing detail changed without showing the value involved. Setting a value, removing one, and accepting or declining a change that Anthropic proposed all lead to the activity type `billing_detail_updated`. A change to the recipients of the organization's billing email is logged separately, under `billing_emails_updated`.

```
GET /v1/compliance/activities?activity_types[]=billing_detail_updated
```